While adding a "try failed cases again" option to the eval script of a banquet seating planner, a developer notices that nobody has said what gets saved afterward. The Claude-based app now produces two exchanges for the same guest list, with two grades and two token counts, and the code keeps whichever values happen to be in memory.

A runner that can re-run a failed case needs explicit case-retry semantics. The developer must decide which attempt supplies the grade, the transcript and the `usage` that land in the results, and write that rule into the runner. Each case's transcript, `usage`, cost and grade should come from the same model call. The default rule is strict scoring per attempt, so a case that passed only on retry is a fail unless the team decides otherwise. Every attempt counts in cost.